**Which Pennylane data can Claude read through the connector?**

The Pennylane connector for Claude covers these areas of the Pennylane accounting platform:

- company context and fiscal years
- customers and suppliers
- customer and supplier invoices and payments
- bank transactions
- the chart of accounts
- journals and ledger entries
- the trial balance, income statement and balance sheet
- VAT and corporate tax returns
- a 4-week change log

All of it is read-only, and Claude sees only the portion that the signed-in user can already see in Pennylane.